Filling in the missing word of a sentence is hard when the line is barely wide enough for three letters. A student teacher preparing vocabulary practice has seen children cram words into margins and wants the gaps long enough to write in.

The rendering guide claude-artifact.md, part of Anthropic's k12-lesson-plan-creation skill (repository anthropics/k12-teacher-skills), treats a blank within a sentence as writing space for students, not a placeholder. On the Design pages it produces for printing, Claude is told to make each blank as long as the words that go there. For one word, that means about 2 inches. For a phrase, the blank takes the rest of the line. Younger students get longer blanks. A sentence with a single missing term would thus carry a gap of about 2 inches, and more than that for the youngest writers.